`ANTHROPIC_API_KEY` and `VOYAGE_API_KEY` are the two environment variables required by the Promptfoo evaluation in the Retrieval Augmented Generation (RAG) cookbook of Anthropic's claude-cookbooks repository. Both must be defined before the evaluation is run. The cookbook sets them with `export` commands, where `YOUR_API_KEY` stands in for the real key:

```
export ANTHROPIC_API_KEY=YOUR_API_KEY
export VOYAGE_API_KEY=YOUR_API_KEY
```